**HTTP 403 `insufficient_scope` from an MCP server in Claude Code**

An MCP server that wants you to authorize a scope can answer a tool call with HTTP 403 `insufficient_scope`. It may do so even for a scope that already appears on your token. The response is to authenticate once more: open `/mcp` in Claude Code, choose the server, and use its menu. Claude Code surfaces the refusal as `MCP server "<name>" needs additional permissions (scope: "<scope>") — run /mcp to re-authenticate`, with the requested scope filled in.